Marking a case as timed out does not guarantee that its request has stopped. In an eval of a Claude-powered app, the runner can give up on a slow case, hand its slot to other work and cease retrying, all while the original call possibly carries on in the background. This is a known limitation of the per-case wall-clock ceiling, the cap on total case time, which has no ability to cancel the request beneath it.